**Q: Where do the web search options live in a Claude `/v1/messages` call? I expected the search cap and the user's location to be top-level request parameters.**

They belong to the tool rather than to the top level of the request. In the Messages API, you enable web search by adding a `web_search` tool to the request's `tools`. Its settings go on that same tool entry: `max_uses` for the maximum number of searches, the domain lists, and `user_location`.

Three versions of the tool exist. `web_search_20250305` is basic search, `web_search_20260209` adds dynamic filtering (Claude runs code that filters results before they reach the context window, on Claude 4.6 and later models and Claude Mythos Preview), and `web_search_20260318` adds response inclusion control.